An API client that names the same betas on every call can break when its self-hosted Claude Managed Agents server is rolled back to 0.17 or an earlier release. Such a release lacks workload authorization grants, a beta feature for getting agents OAuth access tokens, and it refuses one beta value when that value arrives on an environment request or a skill request. The value is `self-hosted-2026-12-01`, and the operator should have clients drop it.